`client.beta.sessions.create()` in the Anthropic TypeScript SDK starts a Claude Managed Agents session from an agent that already exists. The `agent` field references that agent by ID and version, and `environment_id` selects the environment. `title` names the session, while `resources` attaches inputs such as a repository. Below, `agent` and `environment` are the objects returned by their earlier create calls, and `async_tools` is enabled.

```typescript
const session = await client.beta.sessions.create({
  agent: { type: "agent", id: agent.id, version: agent.version },
  environment_id: environment.id,
  async_tools: { type: "enabled" },
  title: "Code review session",
  resources: [
    {
      type: "github_repository",
      url: "https://github.com/owner/repo",
      mount_path: "/workspace/repo",
      authorization_token: process.env.GITHUB_TOKEN,
      checkout: { type: "branch", name: "main" },
    },
  ],
});
```